**Reporting a security vulnerability to Anthropic**

A person who finds a security vulnerability and wants to report it to Anthropic fills in a submission form. The form, which is the reporting channel given for the now-closed Claude Science desktop app, is at https://hackerone.com/4f1f16ba-10d3-4d09-9ecc-c721aad90f24/embedded_submissions/new. It sits on hackerone.com because Anthropic runs its security program through HackerOne.